In a repository with no remote configured, a worktree that Claude Code creates begins at your current local `HEAD`, even though you never asked for that base. The same result occurs if `origin/HEAD` is both missing from the local cache and impossible to fetch. Claude Code otherwise aims for the remote's default branch, and this substitution is the fallback behavior of `"fresh"`, the default value of the `worktree.baseRef` setting.